Fatima inherited a workstation image on which Claude Code was kept from adding the official plugin marketplace. She wants those plugins, so she found the responsible variable, unset it, and started `claude` again. The marketplace is still missing.

The variable was `CLAUDE_CODE_DISABLE_OFFICIAL_MARKETPLACE_AUTOINSTALL`. Set to `1`, it disables Claude Code's automatic registration of the official plugin marketplace, which suits whoever built the image and wanted to add marketplaces by hand. If an interactive session skipped the registration because the variable was set, Claude Code doesn't retry that step after the variable is unset. Relaunching therefore won't help Fatima, but one command will:

```bash
claude plugin marketplace add anthropics/claude-plugins-official
```

That command registers the official marketplace at any time.